**Interview question with model answer: producing a PowerPoint file with Claude**

*Question.* A user clicks a button and expects a `.pptx` file. Using the Claude Messages API and the Python SDK, describe the request, justify each part, and explain how the file reaches your server.

*Model answer.* I would use an Agent Skill, which is a set of task-specific instructions and files that Claude loads when relevant. Anthropic ships a pre-built one for presentations. With Claude Opus 5.6 the call is:

```python
response = client.messages.create(
    model="claude-opus-5-6", max_tokens=16000,
    container={"skills": [{"type": "anthropic", "skill_id": "pptx", "version": "latest"}]},
    tools=[{"type": "code_execution_20260521", "name": "code_execution"}],
    messages=[{"role": "user", "content": "Create a 3-slide presentation on X"}],
)
```

The skill entry has three fields. `"type": "anthropic"` marks a pre-built skill, `skill_id` picks which one, and `"version": "latest"` sets the version. Other IDs include `xlsx`, `pdf` and `docx`.

`container` and `tools` depend on each other. The first makes the skill available in the execution container, and the second supplies code execution, which is how skills run. I send both on every request.

The deck is written inside that container, and the response gives a file ID for each generated file. I retrieve it through the Files API with `client.files.download(file_id)`, or over HTTP with `GET /v1/files/{id}/content`.

*What graders look for.* A strong answer uses plain `client.messages.create(...)` with no beta header. Points are lost for reaching for `client.beta.agents`, `sessions` or `environments`, because those belong to Managed Agents and have no role in a Messages API skill call. Points are also lost for leaving out the code execution tool or for skipping the Files API download.